**Is a live stream the only way to see what my session did?**

*Hey all, I have a small admin script that should check on a Claude Managed Agents session now and then. Holding a stream open feels like overkill. Any alternative in Python?*

Polling works too. Call `client.beta.sessions.events.list` with the session ID and loop over the `.data` attribute of the result, where each event has a `type` and an `id`:

```python
events = client.beta.sessions.events.list(session_id=session.id)
for event in events.data:
    print(f"{event.type}: {event.id}")
```

Use the Anthropic SDK for this in preference to raw `requests` or `httpx`. In a hand-rolled poller, read timeouts such as `timeout=(5, 60)` or `httpx.Timeout(120)` apply per chunk and don't cap the total duration of a call, so a trickling response can block forever.